The per-field credential limits of the Claude Tag API (beta, Claude Enterprise organizations only) all fail the same way: a Bundle credential request outside any of them returns `400` with no error code. The limits cover `display_name`, `allowed_hosts`, `path_prefixes`, `headers`, a header's `name` and `value`, `username`, `password`, `key`, `private_key`, `jwt_lifetime_seconds`, `token_endpoint`, `issuer`, `audience`, `subject` and `scope`. This differs from the limit of 100 credentials per Bundle, which does have a code, `credential_limit_exceeded`.